**Set and Delete Connector Request Block**

A Connector Request Block stops an organization's members from asking for a directory connector. The beta Claude API sets and removes it at one path:

```
POST   /v1/organizations/connector_request_blocks/{directory_connector_id}
DELETE /v1/organizations/connector_request_blocks/{directory_connector_id}
```

Set Connector Request Block, the `POST`, blocks that one connector for the organization whether or not any member asked for it. Delete Connector Request Block, the `DELETE`, removes the block so that members can ask for the connector again.